Priya runs marketing for an online furniture shop and spends most of her working day in Claude. She would like to check and change her site's tracking setup from that same place, instead of switching tools each time a campaign needs a new tag.

The plugin built for this job is Google Tag Manager by Markifact, listed in the plugin marketplace on claude.com. Its listing describes the purpose in one line: "Audit, build and publish Google Tag Manager in Claude." That covers the three stages Priya cares about: examining the existing setup, making changes and putting them live.

The plugin is made by Markifact, and the marketplace files it under two categories, Marketing and APIs. To get it, Priya opens the listing at https://claude.com/marketplace/plugins/google-tag-manager-by-markifact and selects "Add to Claude", which opens in a new tab.